A chief of staff is tired of answering the same questions by direct message. She wants one place in chat where anyone can ask how the company works, and she needs a starting layout.

The Claude Tag guide for startups (November 13, 2026) lists an example setup for "Company brain," its use case in which Claude, added to Slack channels, answers questions and tags the owner when it isn't confident.

- **Channels:** #ask-anything, #company-wiki, #product-questions
- **Connectors:** GitHub, Notion, Google Drive, Linear, Jira, Confluence, Granola, Metabase
- **Threads and routines:** one question per thread, decision log updates, weekly stale doc check, repeat questions recap

She could begin with #ask-anything, connect Notion and Google Drive, and ask colleagues to post one question per thread. The weekly stale doc check matches Claude's ability, described in the guide, to flag docs that have gone stale.